**Q: What's `skills_over_mcp_enabled`? It showed up in our Claude activity export and nobody here recognizes it.**

It marks a change to your organization's Skills over MCP setting. That setting lets members use the skills that connectors serve. In Anthropic's Compliance API, the activity feed at `GET /v1/compliance/activities` returns `ClaudeOrganizationSettingsUpdated` activities, and each lists its changed settings in an `updates` array. `skills_over_mcp_enabled` is the `type` of the entry for this setting. To see what happened, compare `previous_value`, the state before the change, with `current_value`, the state after it. Both are optional booleans that can be null. A `previous_value` of false followed by a `current_value` of true shows that Skills over MCP was turned on for the organization.